"Made several fixes to the project" was all that Kwame's coding assistant kept after its chat history was shortened. It could no longer say which files it had edited or which timeout it had set.

The Claude Cookbook's "Session memory compaction" recipe for the Claude API (Python, `claude-sonnet-4-6`) addresses this with the Completed Work section of its session memory format. Session memory is the structured summary that stands in for earlier messages when a conversation is compacted. Kwame can put this section in his summarization prompt:

```
## Completed Work
Actions successfully performed. Be specific:
- What was created, modified, or deleted
- Exact identifiers (file paths, record IDs, URLs, names)
- Specific values, configurations, or settings applied
```

Only successful actions belong under this heading. Failed approaches go in the separate Errors & Corrections section. For Kwame's session, the entry should name each file path and the timeout value itself.